**A scheduled task ran without one of its connector tools**

A Claude Code cloud scheduled task can proceed with a connector tool left out, without pausing for you to approve it. One cause is an organization-level setting on that tool. Getting the tool back for a task that needs it takes an Owner, who has to lift the restriction, which is the `ask` setting. Connectors are your claude.ai MCP integrations, and cloud scheduled tasks, once known as routines, are in research preview.